A field operations supervisor starts long tasks in Claude Cowork on her office computer, then leaves for site visits and wants those tasks to keep going where she can follow them from her phone. Her company is on a Claude Enterprise plan and her member role is "Custom," so the answer lies in which capabilities her custom role grants.

Three of them relate to Cowork. Cowork gives access to Claude Cowork. Cowork in the cloud lets members run Cowork tasks on Anthropic's infrastructure instead of their own computer, so tasks can keep running across desktop, web, and mobile; this is the one she needs. Chat and Cowork unified lets members use the new unified Claude experience, which combines chat and Cowork. If the organization has a deprecation date for the separate chat and Cowork experience, these three stop being separate capabilities after that date.